# Questions and Answers: Documenting a Table with `/explore-data`

*What does the skill provide for documentation?*
The `/explore-data` skill, part of the data analyst plugin in Anthropic's knowledge-work-plugins repository, includes a Markdown schema documentation template meant for documenting a dataset for team use.

*What goes at the top?*
Six fields describe the table: Description, Grain (one row per what), Primary Key, Row Count (approximate, with a date), Update Frequency (real-time, hourly, daily or weekly) and Owner (the responsible team or person).

*Which sections follow?*
There are four. Key Columns is a table giving each column's Column name, Type, Description, Example Values and Notes. Relationships records joins and parent links such as 1:many. Known Issues holds data quality issues and gotchas for analysts, and Common Query Patterns holds typical use cases.

*What might end up under Known Issues?*
Findings from the skill's consistency checks are data quality issues of that kind. Those checks catch one concept written several ways ("USA", "US", "United States", "us"), numbers stored as strings or dates in various formats, and foreign keys that match no parent record. They also catch business rule violations (negative quantities, end dates before start dates, percentages > 100) and columns that contradict each other, such as status = "completed" with a null `completed_at`.

*Why would a column's number of distinct values matter?*
The template's sample row for `event_type` carries the note "15 distinct values". The skill's segmentation discovery method looks for categorical columns with 3-20 distinct values, a range that includes 15. It then compares metric distributions across the segment values, looks for segments that behave significantly differently, and tests whether segments are homogeneous or contain sub-segments.